Lena manages a yoga studio, and members tell her they found the class schedule in their junk folder. She would also like a proper way for people to opt in and to leave the list.

The Migma plugin for Claude, which handles email marketing, includes tools for both. Its deliverability checks help emails stay out of spam; deliverability means whether a message reaches the inbox. Its consent and unsubscribe tools help users follow email laws like CAN-SPAM and GDPR. Migma's wording for both is that the tools help. Lena can put her schedule email through the deliverability checks and use the consent and unsubscribe tools to manage who joins and who leaves her list.